The LLM judge in the recorded end-to-end evaluation of the July 2024 Claude Cookbook guide "Retrieval augmented generation" was Claude 3.5 Sonnet, and it graded on substance rather than wording. It compared the Generated Answer (the RAG pipeline's output, written by Claude 3 Haiku) with the Correct Answer (the reference). A Generated Answer passed when it kept the reference's core information, left out nothing critical and contradicted nothing. Different phrasing did not count against it, and neither did extra detail.